**Create new agent unlocks the MCP server list**

**Create new agent** is the choice that lets you edit the list of Model Context Protocol (MCP) servers while creating a Claude Managed Agents session on the Claude Console's Sessions page, `platform.claude.com/sessions`. Next, click **MCP server** under **MCP servers** and open the dropdown. MCP tunnels (research preview) come first, ahead of the public connector catalog, and the ones shown are in the session's workspace and have one or more active certificates.